Turn after turn, a coding agent on the Claude API shows large uncached input and cache write counts but few tokens read from the prompt cache. That pattern is the opposite of what an agent loop should produce, since most of its input ought to be cache reads. The developer should confirm that caching is engaged and look for changes in the prefix between requests. The signal is a low cache-read share: `cache_read_input_tokens` is small beside `input_tokens` plus `cache_creation_input_tokens`.